In a theater's costume-inventory tool, the homemade login check returns an error the instant a Claude account token names a key that it hasn't seen. That rule will refuse legitimate users, because the keys that sign Sign in with Claude (beta) ID tokens rotate. The token's header carries `kid`, which names the signing key, and `alg`, which names the algorithm. The verifier selects the fetched key whose `kid` and `alg` both match the header. When none matches, it fetches the keys again from the `jwks_uri` in the discovery document and looks once more. If the fresh set contains a match, the verifier checks the signature with that key using a cryptography library. If there is still no match after the new fetch, the ID token is rejected.